`managed-agents-2026-04-01`, `advisor-tool-2026-03-01` and `output-300k-2026-03-24` are three beta headers from Claude Platform launches in March and April 2026. The first was required on all endpoints of Claude Managed Agents, which launched in beta on April 8, 2026. The second went in requests that used the advisor tool, launched in beta on April 9, 2026. The third unlocked the 300k `max_tokens` cap on the Message Batches API for Claude Opus 4.6 and Claude Sonnet 4.6, announced on March 30, 2026. In each case the date inside the header string differs from the launch date.